**Q: Does every managed MCP server edit in Claude Desktop on 3P still force a restart?**

No. From Claude Desktop 20.24353.0, remote server additions, changes, and removals apply at the next configuration check. A restart prompt remains when:

- You add the first server or remove the last.
- The server is built in, local (`stdio`), runs a helper script, uses the `policy-only` transport, or replaces web search or Web Fetch.
- You set or remove an `ask` or `blocked` tool rule, or add or remove a server having one.
- You remove a server or change its `url` or `name` while `orgPluginSettings` is set or any server has an `ask` or `blocked` rule.
- You change `toolTimeoutSec`, or also change another setting that needs a restart.